**Inspecting the HTTP exchange behind a failed call in the Anthropic Go SDK**

*My `client.Messages.New()` call fails, and I'd love to see exactly what went out and what came back. What's the idiomatic way?*

Use `errors.As` to extract the `*anthropic.Error`, the Anthropic Go SDK's type for non-success responses from the Claude API. From there, `RequestID` identifies the request, `DumpRequest(true)` gives the serialized HTTP request, and `DumpResponse(true)` gives the serialized HTTP response.

```go
_, err := client.Messages.New(context.TODO(), params)
if err != nil {
	var apierr *anthropic.Error
	if errors.As(err, &apierr) {
		println("Request ID:", apierr.RequestID)
		println(string(apierr.DumpRequest(true)))
		println(string(apierr.DumpResponse(true)))
	}
	panic(err.Error())
}
```

Here `params` is your `anthropic.MessageNewParams`. For a shorter log line, `err.Error()` may be enough: on an error status, its text contains the status code and the request ID, if there is one.